**Reading order of the "From" lists**

The "From" lists group the changes needed in a self-hosted Claude Managed Agents upgrade by the release being left. They add up: begin with the first list, "From 0.18.0" in the upgrade to 0.20.0, and stop after finishing the one for your installed release. Unless an item says otherwise, make each change before the maintenance window and only in the new release's files. The old release refuses to start when it meets a setting that it doesn't support.